**Troubleshooting: a package will not install in the Claude code execution container**

*Symptom.* Claude, using the Claude API's code execution tool, tries to install a Python package through `bash_code_execution`, the tool's shell command capability, and the installation does not succeed.

*Cause.* The container is fully sandboxed and cannot reach the internet. Because of that, nothing can be added at runtime; the pre-installed libraries are the complete set. Retrying the command will not change the outcome.

*Fix.* Rework the task around what ships with the container's Python 3.11 environment:

| Need | Available libraries |
| --- | --- |
| Data science | pandas, numpy, scipy, scikit-learn, statsmodels |
| Charts | matplotlib, seaborn |
| Mathematics | sympy, mpmath |
| File processing | openpyxl, xlsxwriter, pillow, pypdf, pdfplumber, python-docx, python-pptx |
| Utilities | tqdm, python-dateutil, pytz, sqlite3 |

A request for a plot made with an unlisted charting package can be restated for matplotlib or seaborn. A PDF job can use pypdf or pdfplumber. Naming the available library in the prompt is a direct way to steer the work toward it.

*Related limits to check.* The same isolated container provides 1 CPU, 5 GiB of RAM and 5 GiB of disk. When redesigning a job to fit the installed libraries, size it for those resources as well. Code that downloads a dataset from a URL faces the same network restriction as a package install, so that data cannot be fetched from inside the container.